**Code review: an advisor configuration aimed at Google Cloud**

A pull request adds an advisor to a coding agent that will run on Claude Models on Google Cloud (Anthropic managed). The advisor tool lets a faster executor model consult a higher-intelligence advisor model in the middle of generation. The author submitted this JSON fragment of an agent definition:

```json
{
  "multiagent": {
    "advisor": {"type": "enabled", "model": "claude-mythos-preview"}
  }
}
```

**Comment 1: wrong API for this platform.** An `advisor` entry in a `multiagent` block is how Claude Managed Agents configures an advisor. On Claude Models on Google Cloud (Anthropic managed), the only API listed for the advisor tool is the Messages API, in beta. Managed Agents isn't listed there, though it is on the Claude API and on Claude Platform on AWS. Please rewrite the change as a Messages API request whose `tools` include an advisor tool of type `advisor_20260301` with the advisor model.

**Comment 2: the model isn't listed here.** Claude Mythos Preview (`claude-mythos-preview`) is missing from the advisor tool's Google Cloud model list. The gap is specific to that model and doesn't cover the whole Mythos family: Claude Mythos 5.2, Claude Mythos 5.1 and Claude Mythos 5 are all on the list. Claude Mythos Preview does appear in the Claude API list, which makes the mistake easy when a configuration is copied between platforms.

**Comment 3: add the beta header.** Once this is a Messages API call, it has to carry the beta header `advisor-tool-2026-03-01`. Type it carefully, because the header writes the date with hyphens, while the tool type `advisor_20260301` uses an underscore and an unbroken date.

**Verdict:** changes requested on all three points.